**A tour of the Claude API usage tiers, from Evaluation to Custom**

A *usage tier* is the level that defines an organization's limits on the Claude API. Organizations are placed on a tier automatically, according to usage history and account standing, and can rise to higher tiers over time as they use the API.

**Evaluation.** An organization that is brand new, or that has little usage on record, may begin here. Its limits sit below the standard ones while account history is established. Anthropic uses these lower starting limits as part of preventing fraud and abuse, and they increase automatically as usage history builds.

**Start, Build and Scale.** Each of these carries a monthly spend cap, meaning the most the organization can spend on the API in a calendar month:

| Tier | Cap per calendar month |
| --- | --- |
| Start | $500 USD |
| Build | $1,000 USD |
| Scale | $200,000 USD |

A team expecting $800 USD of usage in one month would exceed Start's cap and fit within Build's. Scale's figure is the highest of the three. An organization can view its cap, and set a limit of its own, under Spend limits in the Claude Console (`platform.claude.com/spending/spend-limits`).

**Custom.** No monthly spend cap applies on this tier. The organization works out its limits with its account team.

Tiers are one part of a system that exists to mitigate misuse and manage capacity on the API. The limits are designed to prevent abuse while keeping the effect on common usage patterns small.